**`temperature` ranges under Claude API version `2023-06-01`**

`temperature` has two possible rules on Claude API version `2023-06-01`. The full range of 0 to 1 is open to Claude Opus 4.6, Claude Sonnet 4.6, Claude Opus 4.5 and Claude Haiku 4.5, provided that the request runs without thinking. In every other case the only accepted value is 1: those four models with thinking, Claude Mythos Preview, and Claude 4.7 and later models. A value outside the rule that applies returns a 400 error.